The icd10-cm-skill in anthropics/healthcare prescribes a working style for Steps 1–3, which cover selecting conditions for the claim, fixing their specificity and looking up codes. Claude is to carry out these steps with tool calls only, writing no running commentary between searches and no candidate-by-candidate analysis in prose. The skill explains that the reply is consumed by a claims pipeline that reads every code string in it. The final answer is thus the only prose, and the only code strings in it are the claim.